A data scientist is about to pitch a new notebook to Anthropic's claude-cookbooks repository on GitHub and wants to know what she might be asked if the idea is turned down. The repository's `review-issue` command (`.claude/commands/review-issue.md`), which has Claude draft replies to issues, contains an example Proposal Decline Response. After explaining that the cookbooks focus on demonstrating Claude's native API capabilities directly, it encourages the proposer to consider three questions:

- "What specific Claude API features are you showcasing?"
- "How is this differentiated from existing documentation?"
- "Can users run this self-contained without external dependencies?"

The template says the maintainers would be happy to reconsider if the proposal is reframed around these questions. She can therefore check her pitch against them first: name the API features it shows, state what existing documentation lacks, and confirm it runs without external dependencies.